Resources and tools are two things a FastMCP server can expose, and the Python guide in Anthropic's mcp-builder skill (anthropics/skills repository) gives each a distinct job. A resource, registered with `@mcp.resource`, is useful for static or semi-static data that needs only simple parameters, which are supplied through a URI template such as `file://documents/{name}`. A tool, registered with `@mcp.tool`, is for complex operations that involve validation and business logic. FastMCP is the high-level framework in the official MCP Python SDK.